**Q: Since it's called a Meeting SDK bot, I figure the Zoom plugin's meeting SDK skill is the only one I need. Correct?**

A: Not quite, because two skills are required. The Meeting SDK Bot (Linux) guide in the Zoom plugin, a partner-built Claude plugin in anthropics/knowledge-work-plugins, lists `zoom-rest-api` and `zoom-meeting-sdk` (Linux). The `zoom-rest-api` skill handles the work before the join: getting the meeting schedule and retrieving the OBF token, which lets the bot join "on behalf of" a user. The `zoom-meeting-sdk` (Linux) skill covers joining the meeting, controlling recording and accessing raw media.